**Deciding which subagent to change first**

Traffic decides the order of work within a group of changes: the busiest items lead. If there is no traffic data, risk decides instead, and the lowest-risk items lead, meaning those with the fewest tools that change something and the best eval coverage. The groups themselves run in a set sequence of merging subagents, then folding them into the main agent, then the as-tool changes, where a subagent retains its context and returns a structured result. Anthropic's single-agent-loop-kit records this ordering as checkboxes in the Worklist of its plan.